Three questions sort out a platform's obligation toward a given Claude API customer. Do you give the customer zero data retention (ZDR) on one of the certain models that the rule covers? Does the customer use an Anthropic program such as the Cyber Verification Program through your platform? Has Anthropic told you that your platform must use user profiles? A yes to any of them means that the end customer requires a user profile, the record that separates its requests from others.